Reviewing a payroll-lookup server, a security engineer finds two checks that seem to ask the same thing: was this token meant for us? A teammate proposes deleting one.

Both should stay. In the Model Context Protocol (MCP) Python SDK, the `validate_token_resource` setting in `AuthSettings` makes the SDK refuse a token if `AccessToken.resource` isn't `resource_server_url`. It compares what the verifier reported and doesn't look at the token itself. The check on the token's actual audience is the `audience` argument of PyJWT's `jwt.decode`, so the verifier must keep it.

```python
claims = jwt.decode(
    token,
    signing_key,
    algorithms=["RS256"],
    issuer=ISSUER,
    audience=MCP_SERVER_URL,
    leeway=30,
    options={"require": ["exp"]},
)
```

The engineer should also check the installed version. `"validate_token_resource": True` requires SDK version 2.2, and earlier versions ignore it, so the dependency should be `mcp>=2.2`.